Freelancer Marcus juggles jobs for three clients. He has been prefixing task names with client initials so he can tell them apart in a long list, yet he still has to read every line to find the one he wants.

Color is quicker to scan, and Claude Code supports it. In agent view, the research preview screen opened with `claude agents` that lists background sessions, each session's name is tinted with the color set by `/color` in that session.

Marcus runs `/color` inside a session to give it a color. When he sends that session to the background, either by pressing `←` on an empty prompt or by running `/background`, the tint carries over to its row. If he uses one color per client, the names in the list sort themselves out visually.